How little Python does a first MCP server take? A developer prototyping a houseplant-trading app asks this before wiring anything in his cluster to Claude.

The sample server used to test MCP tunnels on Claude Platform (research preview, access by request) with the Anthropic Helm chart gives a minimal pattern, built on the `mcp` package:

```python
from mcp.server import MCPServer

mcp = MCPServer("hello-server")


@mcp.tool()
def hello(name: str = "world") -> str:
    """Say hello to someone."""
    return f"Hello, {name}!"


if __name__ == "__main__":
    mcp.run(transport="streamable-http", host="0.0.0.0", port=9000, stateless_http=True)
```

It creates an `MCPServer` named `hello-server` and decorates one function, `hello`, with `@mcp.tool()`. The `mcp.run` call selects the `streamable-http` transport, host `0.0.0.0` and port 9000, with `stateless_http=True`.